**Q: Once the images and videos are made, what can Claude do on the social media side with Orshot?**

With the Orshot connector, Claude can draft social posts, schedule them and publish them. It can learn your best time to post, and that timing comes from your own engagement data. After posts go out, Claude can read back reach and engagement analytics. The connector also supports automation: Claude can build and run workflows that keep producing content on a schedule. All of this sits alongside Orshot's core function as an API that renders images, PDFs and videos from templates.